**What should I set `CLAUDE_CODE_MESSAGING_SOCKET` to?**

*I saw it in a hook's environment and tried adding my own path under `env` in settings.json.*

Nothing. Claude Code sets this variable itself (v2.1.224 or later), and settings `env` blocks can't set it. In a session that binds an inbox socket, Claude Code exports that socket's path to hooks and Bash commands at bind time. Other sessions on the machine deliver messages to that path.

Each session exports its own socket, not one inherited from a parent. Whatever arrives on it passes through the session's inbound controls. If the session starts with messaging on, the socket is bound before any hook runs, so even your first hook can read the path:

```bash
echo $CLAUDE_CODE_MESSAGING_SOCKET
```